`ANTHROPIC_GOOGLE_CLOUD_*` variables, or the equivalent `--google-cloud-*` flags, hold the project, workspace ID and location that the `ant` CLI uses for Claude Models on Google Cloud (Anthropic managed). Setting any one of the three is enough for the CLI to use these settings, and its credential then comes from Google Application Default Credentials. In the CLI's credential order, these settings come after the Workload Identity Federation environment variables and before the active profile, the configuration file resolved from `<config_dir>/active_config`.